Three questions help a person evaluate results in Claude's Chat. Can this response be used as it is, or does it call for one more turn? After reading Claude's thinking, does the reasoning stand up, or was it only confident in tone? Is the Project supplying the right context, or merely a larger amount of it? Anthropic's curriculum assigns these, in order, to the Basic, Middle and Lasting levels and calls them the Discernment checks for Chat.